The previous engineer at a wedding venue marketplace lost a certificate authority (CA) for the company's Claude Enterprise MCP tunnel and never wrote down its fingerprint. During a token leak check, the Owner sees a certificate that matches nothing on the new engineer's list.

An unrecorded CA, old or new, can account for one certificate only when three conditions all hold. A qualifying case applies: a failed or unfinished replacement or a lost CA, an install printing nothing or a fingerprint missing from **Certificates**, or a return to the old CA. A running proxy might still serve that CA. And no record of its fingerprint exists. When all three are true, the Owner revokes no certificate on the tunnel, contacts the organization's Anthropic account team, and still checks the tokens. If any condition fails, the exception doesn't apply.